Pretrained language models, those that have completed only initial training on unlabeled text, are not inherently good at answering questions or following instructions. Eliciting the behavior you want from them often takes deep skill in prompt engineering. Fine-tuning and RLHF (reinforcement learning from human feedback) refine these models so they are more useful for a wide range of tasks. Claude is based on a model refined in both ways.